Readiness for Claude API Workload Identity Federation with Okta can be checked with three questions. Can the workload request a token from Okta's `/v1/token` endpoint and also connect to `api.anthropic.com`? Does the administrator hold Claude Console permission to create service accounts, federation issuers and federation rules? Can the Okta organization use custom authorization servers? The last answer is yes only when the Okta organization has API Access Management enabled.